**Q: Sync Java `McpClient` is initialized. How do I see the tools, invoke one, and shut down?**

Three methods cover it once `mcpClient.initialize()` has run. Here they are against the Spring AI Java weather server, a Model Context Protocol (MCP) server on protocol version 2025-11-25:

```java
mcpClient.initialize();

ListToolsResult toolsList = mcpClient.listTools();

CallToolResult alert = mcpClient.callTool(
  new CallToolRequest("getAlerts", Map.of("state", "NY")));

mcpClient.closeGracefully();
```

`listTools()` returns a `ListToolsResult` with the server's tools. `callTool(...)` accepts a `CallToolRequest`, built from the tool's name and a map of arguments, and returns a `CallToolResult`. In this example, `getAlerts` receives the two-letter US state code `NY` as its `state` argument. Call `closeGracefully()` when you have finished with the client.